**Custom commands in Claude Code**

Custom commands is a renamed Claude Code term, and the feature is now called skills. The rename does not break existing setups, because files in this directory still work:

```
.claude/commands/
```

A blog post or older doc that explains custom commands is describing what Claude Code currently covers under skills, so "skills" is the word to search for in the Claude Code docs.